**Worked Example: Claude as a Coach for Leadership Work at IG Group**

Anthropic's case study of IG Group, an online trading and financial services company that uses Claude for Work, reports that employees treat Claude as a strategic advisor.

**The situation.** An employee is preparing an executive communication that needs to resonate with specific stakeholders.

**The prompt.** One prompt that IG Group employees use is:

> "If you were my coach, how would you critique this?"

**The purpose.** The question asks for criticism of the work so that the employee can identify blind spots. According to the case study, this practice has proven invaluable for preparing executive communications.

**Why it fits IG Group's experience.** When the company evaluated AI providers, Claude's grasp of nuance and context was what distinguished it, the case study says. Olga Pirog, who leads the Data and AI transformation team, said its natural communication style won colleagues over, and that it "challenges your thinking, identifies overlooked areas, and offers valuable suggestions."

**A related use in performance reviews.** Handling nuance also matters in HR, where Claude produces feedback templates and proposes effective language for different scenarios so that managers align with performance management approaches. Pirog said several executive committee members streamline their performance reviews with Claude because it handles nuances well and saves time.

**A full strategic project.** IG Group's team also built a structured exercise to demonstrate Claude to leaders. Executives were walked through a complete business analysis workflow that began with brainstorming and ended with a presentation. Pirog said that when they saw a days-long process transformed into under two hours, "they were completely blown away."